If a Claude-generated legal summary misstates a fact, a legal concept, or a key point of the original document, it falls short on the criterion called factual correctness. If it instead uses a legal term wrongly, or refers to a statute, case, or regulation incorrectly or out of line with legal standards, the criterion at issue is legal precision. Both belong to the suggested success criteria for legal summarization.